**`provider: bedrock` upstream in the Claude apps gateway**

A `provider: bedrock` entry under `upstreams:` in `gateway.yaml` sends Claude apps gateway inference through Amazon Bedrock. It takes a region and AWS credentials:

```yaml
upstreams:
  - provider: bedrock
    region: us-east-1
    auth: {}
```

The empty `auth` block is the preferred form. It uses the AWS SDK's default credential chain, which covers environment variables, `~/.aws/credentials`, an ECS task role, EC2 instance metadata, or IRSA on EKS.